**`stop_details.resumption` on a `pause_turn` response**

`stop_details.resumption` is present on a `pause_turn` response when a Claude API request uses server tools and enables Resumable Messages (beta header `resumption-2026-10-08`). Such a response has no incomplete block. Resuming it with its token makes the API run each server tool call that has no result yet, apart from skipped calls. If the response has no token, the Resumable Messages steps for a response without a token apply instead.